An operations manager, Ruth, is reviewing test results for her company's document assistant. One reply got half the expected points right yet counts as a failure, and she suspects a bug in the scoring.

If her team follows the end-to-end evaluation in the Claude Cookbook guide on retrieval augmented generation (July 2, 2024), that outcome matches the recorded behavior. A judge model compares the Generated Answer with a reference Correct Answer and gives a binary verdict, true or false, with no partial credit.

In the recorded run, Claude 3.5 Sonnet judged an answer about two advantages of Claude for Sheets. The answer identified parallel evaluation but missed the point about office tasks like survey analysis and online data processing. Claude 3.5 Sonnet called it "partially correct" and still returned:

```xml
<is_correct>false</is_correct>
```

Ruth can read the accompanying `<explanation>` element to learn which key point was missing from a failed reply.